A `fallback` block needs special display handling when `betaAutoResumeMiddleware` is on in the Anthropic TypeScript SDK. With auto-resume on, a fallback model starts the text again instead of continuing it, so text from before the `fallback` block can be repeated after it. When the block arrives, clear the reply's displayed text since the last tool result. Send the history back unchanged. The stream's `text` event does not include the block, so listen for the `contentBlock` event too.